A referral clerk at a small clinic sends a thick stack of records along with a cancer patient and wonders what the receiving specialists must do with it all. Banner Health's experience, described in Anthropic's case study, shows the work on the other end.

For complex oncology referrals, Banner's oncologists had to review hundreds of pages of patient notes, including lab results, imaging reports, treatment histories and consultation notes, in order to create a history of present illness. Dr. Gary Walker, Chief of the Division of Radiation Oncology at Banner MD Anderson Cancer Center, put it this way: "On extreme examples, you get a referral from perhaps another clinic where they could have 100, 200, 300 pages of documents that we have to go through." Banner's Claude-powered platform, BannerWise, now summarizes such incoming records.